Designs in the wrong colors and fonts, which the owner must then redo by hand in Canva, are the cost of guessing a template by name and choosing incorrectly. The risk applies to owners on Canva Pro or Teams, because those users have no brand-template API access. This claim comes from the gotchas file, the list of common failure modes for canva-creator, a skill in Anthropic's Small Business plugin in the anthropics/knowledge-work-plugins repository. It illustrates the mistake with a green brand that ends up with 8 blue designs after Claude picks "Square Post - Blue" on its own.